**Cutting off Claude when its AWS role can assume others**

Two conditions together widen the cleanup when you end Claude Tag's AWS access: the connected role is able to assume further roles, and the connection permitted a host for the AWS Security Token Service (STS). A wildcard entry such as `*.amazonaws.com` counts as permitting it. When both hold, each of those further roles needs its sessions revoked too. Anyone else using such a role is affected by the step, which is done in IAM with **Revoke active sessions**.